`base_url()` and `credentials()`, chained on `ClientBuilder::from_env()`, connect the Anthropic Rust SDK (beta) to a gateway behind a company's sign-in. The first sets the gateway's address. The second receives an async function that fetches an access token and returns an `anthropic::credentials::AccessToken`. Here `oauth` and `http` are an `oauth2` client and its HTTP client:

```rust
let client = ClientBuilder::from_env()
    .base_url("https://gateway.example.com")
    .credentials(async move || {
        let request = oauth.exchange_client_credentials();
        let token = request.request_async(&http).await?;
        anyhow::Ok(AccessToken::new(token.access_token().secret()))
    })
    .build()?;
```